Quick Probes is step 6 of the Zoom Apps SDK 5-Minute Preflight Runbook, which belongs to the partner-built Zoom plugin in anthropics/knowledge-work-plugins. It lists three outcomes to observe in a Zoom App. First, the app loads inside the Zoom client without a blank panel. Second, SDK init succeeds and returns the expected capabilities. Third, the OAuth flow completes and API calls work with the granted scopes.